Consider a service that shows Claude-written summaries to subscribers who have no chat box and no way to send a prompt. Your own code makes every request to the model, yet the subscribers are people outside your business who use the service. When you link the AWS account or Google Cloud project behind it and Anthropic's Verification Portal asks what the account is used for, the correct selection is **Customer use**. Changing that selection later requires Anthropic support.